`usage.cache_creation` splits the prompt cache writes of a Claude API request by entry lifetime. It holds `ephemeral_5m_input_tokens` and `ephemeral_1h_input_tokens`, and the two values sum to `cache_creation_input_tokens`, the count of tokens written to the cache. In this excerpt, 148 plus 100 gives 248:

```json
"usage": {
  "cache_creation_input_tokens": 248,
  "cache_creation": {
    "ephemeral_5m_input_tokens": 148,
    "ephemeral_1h_input_tokens": 100
  }
}
```

The 5-minute figure can include writes you never asked for if the request uses server tools such as web search, because server tool results are cached automatically.